**Q: I've been reading long AI explanations of skills I want for my first job. I figured that if I read enough of them, the skills would sink in. Is that a good plan?**

Reading alone is passive consumption, and Claude Academy's "AI in career planning" lesson (AI Fluency for Students course) says skill building with AI doesn't work that way. It requires two things: specific goals and active practice. The lesson casts the AI as a coach for developing specific capabilities, which means you are the one doing the work. Decide exactly which capability you want to develop, tell Claude or whichever AI you use, and then practice it. For interview skills, that means answering practice questions yourself with the AI coaching you.